# Recipe: detect an unfinished server call before building the next message

An application that mixes async tools with server tools or the MCP connector in the Claude Messages API has three things to schedule: first results (which may be running results, meaning the call is still working), late results that arrive afterward, and the user's text. What it can send depends on whether a server-side call is unfinished.

This Python helper treats the response's blocks as dictionaries. It finds `server_tool_use` and `mcp_tool_use` blocks whose `id` never appears as a later block's `tool_use_id`:

```python
def unfinished_server_calls(blocks):
    found = []
    for i, block in enumerate(blocks):
        if block["type"] in ("server_tool_use", "mcp_tool_use"):
            later_ids = {b.get("tool_use_id") for b in blocks[i + 1:]}
            if block["id"] not in later_ids:
                found.append(block)
    return found
```

The API runs any such call when you send the next request. If the list isn't empty, proceed as follows.

1. Read `stop_reason`. For `tool_use`, answer the `tool_use` blocks in a single `user` message, add late results of earlier calls if you have them, and don't hold a wait call (Claude's call to the wait tool). For a value that is neither `tool_use` nor `pause_turn`, such as `max_tokens`, omit the response from `messages`. For `pause_turn`, send the response back with no `user` message.
2. Queue the user's text. The `user` message can contain only `tool_result` blocks until a response leaves no server tool call, MCP connector call, or run of Claude's code unfinished.

The helper doesn't cover programmatic tool calling. Check each `tool_use` block's `caller` field separately: if it names code execution, Claude's code made the call, so give it a final result because it can't be async. Another call's late result may go in that message.